A chief operating officer at a regional logistics company has been told by her board to bring AI into every department, and she is unsure whether to start by buying software or by doing something else first. Anthropic's Enterprise AI Transformation Guide addresses this in Step 1, titled "Lay the foundation." It says that enterprise-wide AI transformation starts with organizational groundwork, because that groundwork is what enables sustainable adoption and measurable impact. Step 1 names three parts of the work: defining an AI strategy, driving alignment, and establishing a clear AI governance framework. For her, this means deciding where AI should be applied, getting leaders and stakeholders aligned, and putting governance in place. Anthropic says these practices were gleaned from its own experience working with leaders who were charting the course for their organizations' AI journeys.